An event ticketing concierge recently changed which Claude model answers its chats, moving ongoing threads to `claude-haiku-5-5`, and also imported some conversations from a partner's account. A bug report now asks someone to "fix the dropped thinking" seen in the logs.

The entries are in `input_transformations`, which Claude API responses carry when the beta header `thinking-binding-controls-2026-08-01` is sent. Two `thinking_dropped` reasons in preserved thinking aren't the developer's to fix:

- `model_binding_mismatch` means the current model can't read blocks from the model that produced this one. The app should keep sending the whole conversation.
- `organization_binding_mismatch` means another account produced the block, so the API dropped it.

The ticket can close if those are the only reasons logged. An entry with `prefix_binding_mismatch` is different: it means content before the block changed, and the team's code needs a fix.